On his second week, a newly hired backend developer sees an alert for a service he has never heard of. He does not know which team looks after it, where it is deployed, or what else would break if it went down.

The architecture skill in the incident.io plugin for Claude is meant for questions like these. As the plugin's marketplace listing describes it, the skill answers questions about how the organisation's own systems are built and run. That includes what a system is, who owns it and where it runs. Dependencies are covered in both directions: what the system depends on and what depends on it. The skill also deals with the real names of things. With the plugin added, the developer can ask Claude who owns the service and which other systems rely on it.